**500 `api_error` from the routine fire endpoint**

`api_error`, sent with HTTP status 500, signals an unexpected server error at the Claude Code routine fire endpoint. That endpoint, `POST /v1/claude_code/routines/{routine_id}/fire`, is the experimental API for starting a run of a routine, which is a saved configuration on Claude Code on the web. The recommended handling is to retry with exponential backoff, meaning that the wait grows longer after each failed attempt. If the error keeps coming back, the caller should contact support and provide the request ID.